After a Console Admin API key is rejected on a user data endpoint of the Claude Compliance API, decide what the request actually needs. If it needs chats, messages or other user data, switch to a Compliance Access Key made in claude.ai with the `read:compliance_user_data` scope. If the Activity Feed alone is enough, send the Admin API key to `GET /v1/compliance/activities`. There, a string like `claude_chat_created` selects an activity type when passed to the `activity_types[]` filter.